Two long GitHub Actions jobs at a ferry-booking company call the Claude API, one written in Python and one in Java. Both repeat the same token-download step between batches, and the team would like the code to ask GitHub for a token itself.

The jobs use Workload Identity Federation (WIF): the Anthropic SDK exchanges a GitHub identity token, which expires roughly 5 minutes after issuance, for a short-lived Anthropic access token. As an alternative to the file path in `ANTHROPIC_IDENTITY_TOKEN_FILE`, the SDK accepts a token provider that calls `ACTIONS_ID_TOKEN_REQUEST_URL` directly. That endpoint stays valid for the entire job.

The Python job can switch to a provider. The Java job cannot, since Java is the exception to this option. It keeps the file, which the SDK rereads on each refresh, and keeps it current by rerunning the fetch step periodically or in a background loop.